For working with stores, products and orders from Claude, TikTok Shop sellers have a set of nine plugin tools. Stores and categories appear in `get-ecommerce-stores`, `get-sales-channel-stores` and `get-ecommerce-categories`. Products and listings appear in `get-products`, `get-product-listings`, `smart-list-products` and `get-smart-list-result`. The remaining two are `get-orders` and `get-tiktok-shop-performance`. All nine belong to the AfterShip Channels for TikTok Shop plugin.